**Auditing a session request before sending it to your own sandbox**

One check avoids a 400 error when a Claude Managed Agents (beta) session targets a self-hosted environment: look at the type of each attached resource. Anything of type `file` or `github_repository` gets the session rejected with "Environment env_... is a self-hosted environment. `resources` are not supported with self-hosted environments." That wording names no type, so it won't point you to the offending entry. Apply the same check to scheduled deployments on a self-hosted environment. The one type that is allowed is `memory_store`.